Staging works and production does not. A catering chain's file retrieval service downloads claude.ai uploads in one environment and gets 403 Forbidden in the other, with identical code. Comparing the first characters of the two secrets explains it: staging holds `sk-ant-api01-...`, while production holds `sk-ant-admin01-...`.

The production secret is an Admin API key. The Compliance API endpoints for chats, files, projects and attachments are not available to that key type, and they answer it with 403 Forbidden. They require a Compliance Access Key, which has the form `sk-ant-api01-...` and is created in claude.ai. It is the only kind of key that is granted the scopes `read:compliance_user_data` and `delete:compliance_user_data`.

To repair production, provision a Compliance Access Key with the read scope for the Claude Enterprise organization, add the delete scope if the service calls the delete endpoints, and send the key in the `x-api-key` header.